Each time she opens a new cloud session, a game developer re-enters the same preference for the size at which her long conversations get compacted. She keeps the number on a sticky note beside her monitor.

The command she uses is `/autocompact`, and the Claude Code 2.1.345 notes (December 10, 2026) reported an improvement to it in Claude Code on the web. The size she sets is now saved for most of her later cloud sessions on the same model. Two limits matter: it covers most sessions rather than all, and it carries over on the same model, so she may need to set it again after switching models. In a terminal or VS Code, the improvement needs Claude Code v2.1.340 or later.